Last Friday a reworded prompt made a furniture store's support agent too chatty, and undoing it meant redeploying the whole application. The developer wants to try new instructions and step back from bad ones without shipping code.

Claude Managed Agents (beta) versions agents on the server. Each update that changes an agent produces a new version, and a session can be pinned to a specific one. The pin goes in the `agent` argument when the session is created. In Python:

```python
session = client.beta.sessions.create(
    agent={"type": "agent", "id": agent.id, "version": agent.version},
    environment_id=environment.id,
)
```

The `id` names the agent and `version` selects which version the session uses. Pinning is what lets the store promote or roll back without a deploy: new sessions point at a newer version to promote it, or at an earlier one to roll back.